An in-code address comparison follows the database lookup when Sign in with Claude (beta) matches a user to an existing account. Query by the ID token's `email` claim while ignoring case, then test every returned address yourself, because a database might match addresses that aren't the same and admit the user to another person's account. Lowercase only A to Z on both sides, since a built-in case function might alter other letters, and demand identical whole addresses. In Python:

```python
import string

A_TO_Z = str.maketrans(string.ascii_uppercase, string.ascii_lowercase)

def same_address(stored: str, claim: str) -> bool:
    return stored.translate(A_TO_Z) == claim.translate(A_TO_Z)
```